Readers of Zawadi Murray's interactive fiction game sometimes leave mid-chapter to make dinner and come back much later. The game runs on the Claude API and sends only the new messages each turn, so she needs to know how long a reader can be away before that arrangement lapses.

Her game uses message threads, which are in public beta as of November 2, 2026. In a thread, the first request carries the full conversation, and later requests carry the new messages and the ID of the previous response. Two time limits apply. A thread expires 5 minutes after its last request, and it is deleted within 1 hour of its last use.

Both limits count from the latest activity rather than from the thread's start. A reader who replies every two minutes stays inside the expiry window, while one who leaves for twenty minutes returns to an expired thread.